**Q: Which MCP requests stopped following redirects in Claude Code?**

Claude Code 2.1.299 made two changes to how HTTP redirects are handled. First, requests to claude.ai's connector proxy and to Anthropic-hosted MCP servers no longer follow them. Redirects issued by a connector's own server are unaffected by that change. Second, in cloud sessions and self-hosted runner sessions, MCP requests no longer follow HTTP redirects that come from the session's MCP proxy.